**Registering a KMS key with a Claude API organization**

An organization that wants its Workspaces to encrypt data under a key held in AWS KMS, Google Cloud KMS or Azure Key Vault first needs a CMEK external key config describing that key. Such a config is made by sending a `POST` request to `/v1/organizations/external_keys`, and ownership goes to the calling organization. Including the `anthropic-version` header is optional. This beta Claude API operation is named Create External Key.